An organization that processes protected health information (PHI) won't gain Enterprise Frontier Safeguards (EFS) by accepting its terms on Claude Platform, with or without a Business Associate Agreement (BAA). A BAA with Anthropic also closes two other routes for now: on Amazon Bedrock and on Claude Models on Google Cloud (Google managed), BAA holders currently can't get EFS, the beta Zero Data Retention offering for Claude's most capable models.